**Anthropic Human Review under Enterprise Frontier Safeguards**

Enterprise Frontier Safeguards (EFS), a beta offering on Claude Platform, always runs with Anthropic Human Review off. As a result, reviewing Safety Cases is the job of the customer's own team. An organization that connects a Google Cloud Storage bucket to a workspace for customer-owned storage takes on that review work. In the Claude Console, the workspace's side panel reflects the arrangement when **Case review by** reads **My organization**.